**Our proxy team set up the tenant allowlist for Claude for Government. Does it only affect the website, or could someone get around it with Claude Code or the API?**

The tenant restriction check, driven by the `Anthropic-Allowed-Tenant-Ids` header that your proxy injects, applies to every route into Claude for Government:

- the web application, including the tenant and organization admin portals
- the desktop application
- Claude Code
- the Claude for Microsoft 365 add-ins
- direct API calls
- SCIM directory provisioning, the Compliance API, and the Analytics API

Switching clients therefore doesn't avoid it. The condition is that the request passes through your proxy, since a request without the header isn't restricted.